**Object lifetime and teardown in Zoom Video SDK Windows apps**

The UI Integration Guide for Zoom Video SDK Windows, part of the partner-built Zoom plugin in Anthropic's knowledge-work-plugins repository, addresses cleanup for both native and .NET apps.

For the native case, the guide's production review examined the ZoomVideoSDK.Win32 sample and approved its four-step shutdown: leave first, removeListener second, cleanup third and destroy last. The same review credited other defensive habits, namely null checks on SDK pointers throughout and try/catch blocks on all SDK calls. It also passed the sample's complete set of 80+ delegate callbacks in ZoomSDKManager.cpp, its device enumeration interfaces, its Canvas API calls (`startVideoCanvasPreview`, `subscribeWithView`) and its UTF-8 conversion with `WideCharToMultiByte`.

A .NET app adds a wrapper, which the guide's checklist defines as a C++/CLI Class Library with `/clr` enabled, native includes confined to `.cpp` files and `void*` in the headers. The wrapper's lifecycle uses a destructor (`~`), called by `Dispose()` or a `using` statement, together with a finalizer (`!`), called by the garbage collector if Dispose was not. Native objects are deleted in reverse order of creation:

```cpp
!ManagedWrapper() {
    if (m_pHandler) {
        delete m_pHandler;
        m_pHandler = nullptr;
    }
    if (m_pNative) {
        m_pNative->shutdown();  // SDK cleanup
        delete m_pNative;
        m_pNative = nullptr;
    }
}
```

Two of the guide's three runtime errors concern the managed object's state. Using the wrapper after Dispose produces `ObjectDisposedException`, and the fix is to check the `m_disposed` flag. When the garbage collector has moved the managed object, a callback fails with `AccessViolationException`, which `gcroot<T^>` in the native handler fixes. The third, `BadImageFormatException`, is an x86/x64 mismatch, resolved by matching the Platform Target to the native SDK.